One second of sleep between attempts was the whole retry policy in a craft beer distributor's claude.ai cleanup tool, and it kept running into rate-limit responses. The tool removes new-experience projects (those in the new projects experience) through Delete project in the Compliance API, a Claude Enterprise feature.

The wait depends on the result. First, a response with `x-should-retry: false` is never repeated. Otherwise, a timeout or 5xx is repeated with backoff. A 429 is repeated only after at least the number of seconds in `retry-after`, and the tool backs off further if another 429 follows.

```python
def seconds_to_wait(status, headers, attempt):
    backoff = 2 ** attempt
    if status == 429:
        return max(int(headers["retry-after"]), backoff)
    return backoff  # timeout or 5xx
```

The doubling in this Python sketch is the developer's own choice of backoff. The `retry-after` value is a minimum.